A middle school principal has seen generated lessons padded with long paragraphs and decorated with smiley faces. Before her staff try a new tool, she asks what writing rules govern its lesson content.

The `k12-lesson-plan-creation` skill in Anthropic's anthropics/k12-teacher-skills repository sets them for `lesson.json`, the file from which every document in a lesson package is made. Claude is told to keep the writing tight and to put no emoji in the JSON content; what a canvas page adds around that content is left to the canvas. The content rules in the skill's `references/output.md` file apply in full. The brevity rules in that same file are hard requirements, and they cover every text field in `lesson.json`, from a section's paragraph to a callout's text.